Claude Opus 5.5 already runs at `high` effort on a wind-farm monitoring dashboard's code, and defects still slip through to the field. The team asks what a move to Claude Fable 5.2, the frontier model, would buy and at what price.

Anthropic's internal defect-search benchmark compared the two working alone, with Claude Fable 5.2 run on November 3 to 4, 2026, before its release. Even at `low` effort, Fable 5.2 (mean F1 0.866, $357 USD per run) beat Opus 5.5 at `high` by 1.6 points, at 1.5 times the cost. At `high`, Fable 5.2 reached 0.909 for $563 USD, which is 5.9 points ahead at 2.4 times the cost.

That gives the team two steps up. Claude Fable 5.2 at `low` is the modest one, and `high` suits the case where a missed defect justifies the larger bill.